An omitted or `null` `workflows` value means "enabled" at two moments in Claude Managed Agents (beta): when an agent is created with the `multiagent_20261001` type, and when an existing agent is switched to that type. In both cases dynamic workflows, the ability to start workflow runs, come on. The recommended practice is to write `workflows` out explicitly anyway instead of relying on the default. To get the opposite result, send:

```
workflows: {"type": "disabled"}
```